# Code review: a context report built on `getContextUsage()`

This TypeScript Agent SDK (`@anthropic-ai/claude-agent-sdk`) snippet was submitted for review. `q` is the Query object that `query()` returned, and `FREE_ROW_LABEL` is a string constant copied from display output.

```typescript
const usage = await q.getContextUsage();
const free = usage.categories.find((c) => c.name === FREE_ROW_LABEL);
const sessionInputTokens = usage.apiUsage!.input_tokens;
const toolTokens = usage.systemTools!.reduce((n, t) => n + t.tokens, 0);
```

**Line 2.** The `name` of a `categories` row is display text. Classify on `kind` instead, which is `"used"`, `"free"`, `"buffer"` or `"deferred"`, matching `SDKContextUsageCategory`. It needs Agent SDK v0.3.268 or later.

**Line 3.** The variable name promises a session total, but `apiUsage` covers only the latest API response. Its fields are `input_tokens`, `output_tokens`, `cache_creation_input_tokens` and `cache_read_input_tokens`. The whole value can also be `null`, so the `!` assertion is unsafe.

**Line 4.** `systemTools` is declared as optional in `SDKControlGetContextUsageResponse` but is absent from the response, as are `deferredBuiltinTools` and `systemPromptSections`. The `reduce` call has no array to run on. On Agent SDK v0.3.304 or later, a single category row can be selected by its optional `id`. The listed values are `system_prompt`, `system_tools`, `mcp_tools`, `mcp_instructions`, `mcp_tools_deferred`, `system_tools_deferred`, `custom_agents`, `memory_files`, `skills`, `messages`, `autocompact_buffer`, `compact_buffer` and `free_space`. A later Claude Code version can send an `id` that the installed types don't list, and such a value should be treated as absent.

Suggested revision:

```typescript
const usage = await q.getContextUsage();
const freeRows = usage.categories.filter((c) => c.kind === "free");
const lastInputTokens = usage.apiUsage?.input_tokens;
const toolTokens = usage.categories.find((c) => c.id === "system_tools")?.tokens;
```